An animation student, Lena, wants a cartoon character that her program renders to appear in a video session in place of a camera picture. She needs to know how her code gets a way to send frames and which capabilities are supported.

`IZoomVideoSDKVideoSource` is the video-injection interface of the Zoom Video SDK for Linux. The API reference in the Zoom plugin (Anthropic's `knowledge-work-plugins` repository) gives it five callbacks:

```cpp
class IZoomVideoSDKVideoSource {
public:
    virtual void onInitialize(IZoomVideoSDKVideoSender* sender,
                             IVideoSDKVector<VideoSourceCapability>* supportCapList,
                             VideoSourceCapability& suggestCap) = 0;
    virtual void onPropertyChange(IVideoSDKVector<VideoSourceCapability>* supportCapList,
                                 VideoSourceCapability suggestCap) = 0;
    virtual void onStartSend() = 0;
    virtual void onStopSend() = 0;
    virtual void onUninitialized() = 0;
};
```

`onInitialize` answers both of Lena's questions. It supplies the `IZoomVideoSDKVideoSender`, which is the raw video sender, along with a list of supported `VideoSourceCapability` values and a suggested capability. `onPropertyChange` passes the supported list and a suggestion without the sender. `onStartSend()`, `onStopSend()` and `onUninitialized()` take no arguments.